**Q: At high effort, Claude Code often lays out a plan first. Is it then locked into every step?**

The plan can change as the work proceeds. Lydia Hallie's July 7, 2026 article on Claude Code says that at higher effort levels Claude often starts by creating a plan, and the effort level (the setting for how much work Claude does on a request) influences that plan's depth and breadth. The plan is not frozen in place, though. As Claude receives results from its actions, it updates the progress made and how certain it is of the accumulated result. You can see this in Claude Code when task lists get revised mid-run.